**Reading Claude's answer as plain text**

A Claude API response arrives as a list of content blocks, and an application that wants a printable answer has to pick out the text. The April 3, 2024 Claude Cookbook calculator recipe uses Python's `hasattr` to skip blocks without a `text` attribute, stops at the first block that has one, and falls back to `None`. The recipe stores the outcome in `final_response`:

```python
final_response = next((block.text for block in response.content if hasattr(block, "text")), None)
```